Sending a request to the wrong Zoom MCP surface can cause a tool-not-found error, so the Zoom plugin for Claude records which address belongs to which server. A call to `https://mcp.zoom.us/mcp/docs/streamable` reaches Zoom Docs MCP. A call to `https://mcp-us.zoom.us/mcp/whiteboard/streamable` reaches Whiteboard MCP. The remaining address of the three, `https://mcp-us.zoom.us/mcp/zoom/streamable`, is the endpoint of the server named Zoom MCP.